**Q: My understanding is that Claude should open the Zoom plugin's WebSockets skill first whenever someone asks about Zoom events. Correct?**

No. The `setup-zoom-websockets` skill in the partner-built Zoom plugin for Claude describes itself as background reference for persistent Zoom event streams. Its instruction is to prefer workflow routing first, and then to use the file when WebSockets are plausibly better than webhooks. So a general question about Zoom events goes through routing before this reference comes into play.

The skill lists five trigger phrases:

- "zoom websockets"
- "websocket event subscription"
- "persistent zoom events"
- "low latency zoom events"
- "zoom websocket connection"